Sana from Workday is a plugin listed in the Claude marketplace, at claude.com/marketplace/plugins/workday. It connects Claude to Sana, and its listing sums up the purpose in one line: "Bring Workday agents, data, and actions into Claude." The plugin works as a connector, a link through which Workday's agents, the data they draw on and the actions they support become reachable from inside Claude.